A supplier of warehouse equipment writes to ask how a clause in its contract applies to next quarter's deliveries. The commercial counsel who handles that supplier wants a written answer without starting from a blank page. In Anthropic's Legal Productivity Plugin, the `/legal-response` skill treats this as a vendor legal question, invoked with `vendor` or `vendor-question`:

```
/legal-response vendor
```

Claude is told to collect four details so that the template can be customized: the vendor name, the reference agreement (if applicable), the specific question being addressed, and the relevant contract provisions. The agreement is the only item marked as conditional. Before this step, the skill looks for escalation triggers, such as a dispute or potential breach, and stops the templated reply if it finds one. The output is not legal advice and should go through review by qualified legal professionals.